Anthropic's AI-native SDLC playbook recommends exposing deployment to the agent through MCP as the fourth step of its CI/CD play. With MCP servers set up for the deployment targets, deploy, status and rollback become tools that Claude can call, each scoped per environment. In the playbook's words, the result is that "the agent's deployment powers are an allowlist rather than a shell script with credentials."